# Pairing session: the `location` parameter that went missing

*Two engineers are building a weather assistant on the Claude API. Their client tool, `get_weather`, runs in their own code.*

**Priya:** This `tool_use` block has no `location`, and our schema requires it.

**Tomás:** An invalid call like that usually means Claude lacked the information to use the tool properly. What do our descriptions say?

**Priya:** Very little.

**Tomás:** We're still in development, so the best move is to make the `description` values in the tool definition more detailed and retry the request.

**Priya:** And if I want to continue the conversation that's already under way?

**Tomás:** That works too. Answer the call with a `tool_result` that flags the error:

```json
{
  "role": "user",
  "content": [
    {
      "type": "tool_result",
      "tool_use_id": "toolu_01A09q90qw90lq917835lq9",
      "content": "Error: Missing required 'location' parameter",
      "is_error": true
    }
  ]
}
```

Claude can then make the call a second time with the location included.

**Priya:** Our handler returns `"failed"` for every exception. Isn't the flag enough?

**Tomás:** A bare `"failed"` leaves Claude guessing. Say what broke and what to try next. For throttling, something like `"Rate limit exceeded. Retry after 60 seconds."` gives Claude the context to recover or adapt.

**Priya:** Can we get the inputs to match the schema in the first place?

**Tomás:** Strict tool use is the feature for that. Add `strict: true` to the tool definitions, and the tool inputs follow the schema.

**Priya:** Then I'll expand the descriptions, set `strict: true` on `get_weather`, and rewrite the error strings.